A product manager for a sales coaching tool is drafting a feature list. He wants the tool to know who is on the call, invite a colleague, control recording, show a notification, and react when someone starts sharing. He needs to know which of these Zoom supports.

The zoom-apps-sdk skill in the Zoom plugin of Anthropic's knowledge-work-plugins repository sorts the Zoom Apps SDK (`@zoom/appssdk`) into groups, and five of them cover his list. Context APIs return meeting, user and participant info. Meeting Actions share the app, invite participants and open URLs. Media Controls handle virtual backgrounds, camera listing and recording control. UI Controls expand the app, show notifications and pop the app out. Events let the app react to meeting state, participants, sharing and more. Each item on his list therefore maps to one of these groups.